**What can I read back from an Anthropic vault credential in Terraform?**

The `anthropic_beta_vault_credential` data source, part of the Anthropic Terraform provider (public beta), has seven top-level read-only attributes:

- `id` is the credential's unique identifier.
- `display_name` is its human-readable name.
- `metadata` is a Map of String holding arbitrary key-value metadata attached to the credential.
- `auth` is the credential's authentication configuration, a nested attribute.
- `created_at` and `updated_at` are timestamps in RFC 3339 format.
- `archived_at` records when the credential was archived, and it is null if the credential has not been archived.

Checking whether `archived_at` is null therefore tells you whether the credential is archived. Sensitive fields are never returned in responses.